**OpenSTAAD MCP Server: "AI-friendly"**

The OpenSTAAD MCP Server, which lets Claude interact with Bentley STAAD.Pro models, is called "AI-friendly" in Bentley Systems' Claude marketplace listing. By Bentley's account, the server provides documentation, guidance and feedback, and it delivers them through dedicated tools. The stated aim is to help a user's AI agent ramp up quickly on the STAAD.Pro API.